**My Downloads folder is a disaster, with hundreds of files, random names, and receipts mixed in. Can Claude Cowork deal with that, or does it only write text?**

It can work on the files themselves. Claude Cowork, Anthropic's agentic tool for multi-step knowledge work on paid plans, can sort hundreds of files into categorized folders from a request like "Organize my Downloads folder by type and date." It can also batch rename files with a consistent pattern, such as YYYY-MM-DD formatting. For the receipts, drop them in a folder and ask Claude to create a formatted expense report.

Claude can only read and write files in folders you've connected. Because it takes real actions on those files, review its planned actions before you let it proceed.